**A 400 error that no change of model avoids**

Some 400 errors around thinking depend on the model, but this one doesn't. A Claude API request with thinking set to `"between_tools"` or `"disabled"` is rejected by every model if it also says how to treat thinking blocks whose preceding content changed. Both modes mean thinking is off. The fix is to leave that instruction out of such requests: omit `thinking.block_binding.prefix_mismatch_behavior`, the beta setting that `thinking-binding-controls-2026-08-01` adds, and send it only with thinking on, for example alongside `"type": "adaptive"`.